A restaurant group's purchasing lead remembers that a colleague sent something about a new produce supplier, and that it came fairly recently. A broad search for "supplier" would bring back years of unrelated material from every tool the company uses.

The `/search` command in the Enterprise Search plugin, listed in the Claude marketplace, queries across all sources at once and also supports filters that narrow the query. The filters include `from:`, `in:`, `after:` and `type:`. Because she knows who sent the message and roughly when, `from:` and `after:` are the ones that match what she remembers, while `in:` and `type:` are available as well. The query still goes across her connected chat, email, cloud storage and other tools in one step, so she narrows it once and does not repeat it app by app.